After a rebrand, a coffee-subscription company's trace collector lives under a new domain name. The developer plans to edit one URL in the Claude Console and be done, but the saved API key and a second address also need attention.

The setting belongs to an OpenTelemetry destination, which gives the Claude API an OTLP endpoint for its spans and the headers to authenticate with. Changing the host of the **OTLP endpoint URL** brings two more steps. The header values must be entered again, so she has the collector's API key ready. And if the destination has a **Traces endpoint URL**, it must get the same new host or be cleared.

With the admin role, she opens the OpenTelemetry settings page while the **Workspace** filter shows **All**, clicks the destination, makes these edits, and clicks **Save**.